**Briefing: QuickDesign's changing model registry**

**Situation.** The list of models behind the `quickdesign` command-line tool is not fixed. QuickDesign's model registry is database-driven, and it changes as new providers appear, old versions are retired and pricing tiers are revised.

**What the skill asks of Claude.** The QuickDesign CLI skill, a plugin named `quickdesign` in Anthropic's claude-plugins-community repository, says: "Don't hardcode model assumptions". When Claude has alternatives to choose between, it queries the registry first. Checking which model is alive is the pre-flight phase of a job.

**Commands for the check.**

```bash
quickdesign video models
quickdesign image models
quickdesign cost
quickdesign cost --category video
quickdesign cost <slug> -d <duration> -r <resolution>
```

The `video models` subcommand reports which video models are active, and `image models` does the same for image-edit models. Run without arguments, `quickdesign cost` displays every model grouped by category, while `--category video` restricts the view to video. Supplying a model's slug (its short identifier) together with a duration and a resolution yields the exact compute for that model and those parameters.

**Keeping the skill current.** Each documented model has a card in the `models/` folder. When a model lands that is a better fit than the present default, the maintainer creates `models/<slug>.md` for it and copies the format from any card already there. A further edit depends on a condition: if the new model becomes the universal default, cardinal rule #0 (which currently names `seedance-2.0-r2v` as the default video model) and the decision tree are updated as well.